**Declaring version and body format when inviting a user**

An invite request to the Claude API can state which API version it uses and that its body is JSON. In the example call Anthropic gives for Create Invite (POST `/v1/organizations/invites`), the version is `2026-10-21`, sent in the optional `anthropic-version` header, and the format is `application/json`, sent in `Content-Type`.

```bash
curl https://api.anthropic.com/v1/organizations/invites \
    -H 'Content-Type: application/json' \
    -H 'anthropic-version: 2026-10-21' \
    -H "Authorization: Bearer $ANTHROPIC_API_KEY" \
    -d '{"email": "user@example.com", "role": "user"}'
```